**Live sharing in Claude Data (beta)**

Live sharing is a beta feature of Claude Data, Claude's tool for building dashboards from company data. With it, people in your organization see a dashboard's results from your connections, including saved results. It runs on your access to the data source, so anyone you share the dashboard with sees those results even if they have no access to that source themselves. Check what the dashboard shows first. Live sharing is on by default on Team plans and off by default on Enterprise plans.